Auditing a specified financial model in Claude for Financial Services involves both a skill and a scope setting. The skill is `audit-xls`, and the scope it is loaded with for this job is **model**. Claude receives the instruction to load the skill that way, and to carry out the audit, from a slash command in the financial-analysis plugin of Anthropic's GitHub repository anthropics/financial-services. That command is named `debug-model`.